A math-tutoring service on Claude Fable 5.1 wants Claude to work harder on proofs and ease off for small talk. The developer changes the request's top-level `effort` setting between turns and finds that the cached conversation gets invalidated each time.

Per-message effort on the Claude API avoids this. Under the beta `mid-conversation-output-config-2026-07-01`, the developer appends a system message with empty content that carries only the new setting. The ellipsis below stands for the chosen effort value:

```json
{"role": "system", "content": [], "output_config": {"effort": ...}}
```

The new effort applies to later turns. A top-level `effort` change invalidates the messages cache, meaning the cached conversation history, and this message causes no such invalidation. The tutor therefore leaves top-level `effort` alone, adds the message after everything already sent, and keeps it in place on subsequent requests.